If Claude Code's PR Steward didn't start on a GitHub pull request, the description is one place to inspect, because a marker there makes PR Steward skip the pull request. Recovery takes two steps in order: delete the marker from the description, then comment `@claude steward`. The text to search for is:

```
<!-- claude-pr-steward-disable -->
```